# Pairing session: tracing a session event in Ruby

Two developers were adding OpenTelemetry tracing to a Ruby program that sends session events to the Claude API through the Anthropic Ruby SDK.

**Mara:** I want the event we send to show up under our own step, the one called `summarize_issues`. How do I tell the SDK about that step?

**Ilya:** You call the SDK while that step's span is open. A span is the record of one operation, and ours comes from a block on the application's tracer:

```ruby
tracer.in_span("summarize_issues") do
  # send the session event here with client.beta.sessions.events.send_
end
```

**Mara:** Is the underscore at the end a typo?

**Ilya:** No. In Ruby the method is spelled `send_`. You reach it through the beta namespace, as `client.beta.sessions.events.send_`.

**Mara:** And what will the trace look like afterwards?

**Ilya:** There are three layers. `summarize_issues` contains the SDK span, and the SDK span contains the API span.

**Mara:** So if I moved the call to the line after `end`?

**Ilya:** Then it would no longer be made from inside our span, and being inside is what the pattern depends on. Leave it in the block.

**Mara:** One more thing. Our `OpenTelemetry::SDK.configure` block is near the bottom of the script, after this code.

**Ilya:** Move it up. That block registers the tracer provider, and the provider has to be registered before the first call you want traced. For us, that first call is this event.